**Worked example: a plant on Infor M3 and Limble**

Suppose a plant runs Infor M3 as its ERP, Limble for maintenance, and an MES, and it installs Anthropic's Claude for Manufacturing plugin.

During setup the plant names its maintenance system and its MES. Neither is among the systems the plugin connects to directly, so both run on scheduled file exports. The plugin's README observes that a plant unable to offer an API can almost always offer a nightly CSV, because it is already producing one for somebody's spreadsheet. Limble publishes an MCP server, so the `custom-connector` skill can add it whenever the plant chooses.

The M3 connection has known gaps. Infor M3 gives the plugin no standard cost, no quote history and no routings. The skills say so and use their fallbacks, which are covered in `shared/erp-connectors.md`.

A planner then asks, "why don't these numbers match?" That request goes to `data-consolidate`, which reads the export folder plus whatever is connected and joins the records on identifiers the plant already has: part number, production work order, sales order, lot, asset and supplier. The planner gets one workbook and a report that names every record that did not match and what to do about it. Had M3 never been connected, the skill would still have run, since it needs no connector at all; scheduled exports are the designed path, not a fallback.

Finally the plant lets the scheduled Morning plant pulse chain run overnight, with `data-consolidate` feeding `daily-production-report`. Of the plugin's five chains, only this one has no approval gates. The README calls it safe to run unattended because it writes to no system of record and keeps its dashboard in the user's own artifact store.